Functional code delivered consistently on complex, multi-step development tasks, together with accurate tool calls, was one reason a company building apps from natural language prompts picked Claude on Google Cloud's Vertex AI. Its CEO, Amitay Gilboa, pointed to how the model aligned with user input and to its stability in building code and executing tool calls. Anthropic's customer story reports this outcome from the model evaluation carried out by Spring.new.